Priya recently joined a legal department and finds it odd that a small supplier dispute gets the same questions as a major lawsuit, and that the answers end up in three separate files. She asks a colleague why.

The design comes from the `/matter-intake` skill in the litigation-legal plugin of Anthropic's claude-for-legal repository. Every new matter goes through the same intake so that the portfolio stays comparable, and each of the three files has its own job.

The rows in `_log.yaml` are uniform, which lets the status skill roll them up across matters. The narrative in `matter.md` captures what a structured row can't. The file `history.md`, seeded at intake, becomes the matter's event record. For Priya's supplier dispute, the row makes it comparable with larger cases, while the narrative carries its particulars.